**Making something translucent in a `pptxgenjs` deck**

To make a fill or image see-through in `pptxgenjs`, give it `transparency` from 0 to 100; for a shadow, use `opacity` from 0.0 to 1.0. Swapping them produces no error and no effect. Putting alpha into the color string is worse: an 8-digit value such as `"00000020"` corrupts the file, and so does a leading hash as in `"#FF0000"`. Red is written `color: "FF0000"`. These warnings come from the `pptx` skill that Anthropic publishes in its anthropics/skills repository on GitHub.